**Case study: a session's GitHub secrets from creation to replacement (Claude Managed Agents, Java SDK)**

A team runs a maintenance agent against one repository, using the beta Managed Agents API of the Anthropic Java SDK. The agent, environment and vault were provisioned during setup, and the service keeps their IDs.

*Opening the session.* The service fills in five builder settings, namely the agent, the environment, async tools, a vault and a resource, then submits them:

```java
var session = client.beta().sessions().create(SessionCreateParams.builder()
    .agent(agent.id())
    .environmentId(environment.id())
    .asyncTools(BetaManagedAgentsSessionAsyncToolsEnabledParams.builder().build())
    .addVaultId(vault.id())
    .addResource(BetaManagedAgentsGitHubRepositoryResourceParams.builder()
        .url("https://github.com/org/repo")
        .mountPath("/workspace/repo")
        .authorizationToken("ghp_your_github_token")
        .build())
    .build());
```

*A new token arrives.* Later the team issues a replacement GitHub token for the repository. An engineer first opens the vault code, then notices that two separate credentials exist. The vault, attached through `.addVaultId(vault.id())`, is where the GitHub MCP credential is kept. The repository token was set by `.authorizationToken(...)` on the mounted resource, so the resource is the thing to update.

*Applying it.* The change takes two calls. The first finds the resource ID, and the second writes the new token:

```java
import com.anthropic.models.beta.sessions.resources.ResourceUpdateParams;

var listed = client.beta().sessions().resources().list(session.id());
var repoResourceId = listed.data().get(0).asGitHubRepository().id();

client.beta().sessions().resources().update(repoResourceId, ResourceUpdateParams.builder()
    .sessionId(session.id())
    .authorizationToken("ghp_your_new_github_token")
    .build());
```

Since this session was created with a single resource, reading the first entry with `get(0)` finds the repository.